**Q: I'm new to this. When my agent schedules a cron job, how can I tell whether the job was saved to disk or only belongs to the current session?**

Check the `durable` field in the output of the `CronCreate` tool. In the Claude TypeScript Agent SDK, `CronCreateOutput` always includes the job's `id`, a human-readable schedule in `humanSchedule`, and a `recurring` boolean. The relevant part of the type looks like this:

```typescript
type CronCreateOutput = {
  id: string;
  humanSchedule: string;
  recurring: boolean;
  durable?: boolean;
  // other optional fields omitted
};
```

When `durable` is true, the job was persisted to `.claude/scheduled_tasks.json`. When it is false, the job is session-only. Because `durable` is optional in the type, compare it explicitly with `true` or `false` instead of assuming it is set.